A recipe site's ingredient-substitution helper ran untouched for a year, and then every call to the Claude API started failing. Its configuration pins the model to `claude-sonnet-4-20250514`.

That model is gone. Anthropic retired Claude Sonnet 4 (`claude-sonnet-4-20250514`) and Claude Opus 4 (`claude-opus-4-20250514`) on June 15, 2026, and all Claude API requests to either model return an error. Retrying the same request will not help, since the failure comes from the model ID.

Each retired model has a recommended upgrade. Claude Sonnet 4 users should move to Claude Sonnet 4.6, and Claude Opus 4 users to Claude Opus 4.8. For the recipe helper, the fix is to change the pinned model to Claude Sonnet 4.6. Researchers who need the retired models themselves have a separate route: they can request ongoing access through the External Researcher Access Program.